Managed Agents is the Claude Platform product where thinking titles are not available. A thinking title is a short status line streamed while Claude reasons, and on the Messages API it is requested, in beta, by setting `thinking.display` to `"titles"`. An agent has no `thinking` field at all, which leaves it with no display setting to hold that value. Session events are the way to follow an agent's progress in Managed Agents.